Priya maintains a small booking app and is tired of clicking through every screen by hand before each release. She works in Claude and wants help writing tests, running them and finding out why they fail.

The Claude plugin marketplace lists a plugin for this job, E2e, at claude.com/marketplace/plugins/e2e. Its stated purpose is "Write, run and debug tests," which covers all three things Priya needs.

To get it, she opens that listing and uses its "Add to Claude" link. The plugin does two things in setting itself up. It installs e2e@0.26.1, meaning version 0.26.1 of the e2e testing tool, in Claude's plugin cache. It also starts e2e's MCP server. Priya therefore knows the exact version of the tool that she is getting and where it is placed.